Lena's laptop battery died while Claude Code was editing a thesis-analysis tool in its own copy of her repository. She never quit the session, and she fears that picking it up again will drop Claude into her main folder, where it might edit the wrong files.

Claude Code handles this without the `--worktree` flag. Her copy is a git worktree, and the session was isolated in it, meaning Claude Code blocked edits to the main checkout. When you resume a session that ended isolated in its worktree and that you didn't exit, Claude Code returns it to that worktree and keeps it isolated, after verifying that the worktree is still a separate checkout. The same holds for interactive resumes, for `--continue` and `--resume` in non-interactive mode with `-p`, and for the Agent SDK.